**Designing tables for a job history screen**

Before building a history screen for a wind-farm maintenance planner, a developer has to decide which records to store for each large agent job. A flat list of messages has proved unreadable.

The structure of a workflow run in Claude Managed Agents (beta) suggests a schema. A workflow is a program that an agent writes to run many agents, and a workflow run is one execution of it. The run has three layers:

1. The run itself, which the server executes in the background.
2. Phases, the named stages into which a workflow can divide its work, such as "Read the contracts."
3. Agent threads. Each agent works in its own session thread, which the server creates when the workflow needs it.

A history screen can nest threads under phases and phases under runs. Phase names differ between jobs, because each workflow has its own phases and agents.